A parcel-locker support agent runs on Claude Sonnet 5.5 with `thinking: {"type": "between_tools"}`. The team adds a step that raises effort when a customer reports a lost package, and the first such chat is rejected with a 400 saying that effort cannot change when thinking is disabled.

The added step is per-message effort, a beta Claude API feature that needs the `mid-conversation-output-config-2026-07-01` header:

```json
{"role": "system", "content": [], "output_config": {"effort": "high"}}
```

The message is well formed. The conflict lies in the thinking setting: on Claude Sonnet 5.5, a per-message effort change combined with `between_tools` triggers this error, even though the request never says `disabled`. There are two ways to let effort vary. One is to drop the `thinking` field from the request. The other is to send `thinking: {"type": "adaptive"}` in its place.